**Our in-house verifier for Anthropic's transparency log already handles ML-DSA-65. Should we reject any checkpoint that lacks that signature starting February 5, 2027?**

Require it, but hold off on rejecting for one more week. The Access Transparency log (beta, read through the Claude Compliance API) starts serving checkpoints, its signed statements of size and root hash, with both ECDSA and ML-DSA-65 signatures on February 5, 2027. A custom verifier that supports ML-DSA-65 should demand that signature on top of the ECDSA one. Before February 12, 2027, however, it should still accept a checkpoint that has no ML-DSA-65 signature. Use February 12, 2027, as the date your strict check begins.